A product counsel receives a letter claiming that a new feature infringes another company's intellectual property. Two questions come to her first: what legal duties arise right now, and which signed papers might be touched by the dispute? The incident brief from the `/brief` skill in Anthropic's legal plugin gives each question its own section. "Immediate Legal Considerations" covers regulatory notification requirements, preservation obligations and privilege concerns. "Relevant Agreements" lists the contracts, insurance policies or other agreements that may be implicated.

She types `/brief incident` with a short description of the letter. The skill directs Claude to scan connected sources, including documents for policies, response plans and insurance coverage, and the CLM (the contract system) for affected contracts, indemnification provisions and insurance requirements. The brief is not legal advice and should be reviewed by qualified legal professionals before she relies on it.